`gitlab_configuration_created` is a Compliance API activity type meaning that an organization admin created a self-managed GitLab configuration for syncing plugin marketplaces. Its counterpart, `gitlab_configuration_deleted`, means an organization admin deleted a self-managed GitLab configuration. Both appear in the activity list at `GET /v1/compliance/activities`, where the `activity_types[]` query parameter can narrow the results to them.